**Confirming or cancelling a change of model**

A research group's coordinator wants everyone on a project to stay on one model in Claude Code, and has been relying on a message pinned in the team chat. He would prefer a check at the moment someone switches.

A `PreModelSwitch` hook does that. It is a script that fires before Claude Code applies a model switch requested by the user or a client. It exits 0 and prints JSON with the same `permissionDecision` field that `PreToolUse` hooks return:

```json
{"hookSpecificOutput": {"hookEventName": "PreModelSwitch", "permissionDecision": "deny"}}
```

`"allow"` lets the switch proceed and `"deny"` cancels it. `"ask"` depends on where the switch comes from: running `/model` in an interactive session has the user confirm it, while everywhere else Claude Code treats `"ask"` as a refusal. If he chooses `"ask"`, switches made any other way will be refused.